**Searching outside the working directory needs a resolvable `rg`**

To avoid running a search that your `Read` deny rules don't cover, Claude Code blocks searches beyond the working directory whenever the `rg` (ripgrep) binary can't be resolved to an absolute path. There are two ways forward: confine searches to the working directory, or install ripgrep through your package manager so that `rg` on `PATH` resolves absolutely. The refusal text is `ripgrep was found only by name on PATH, and a search outside the working directory cannot apply your Read deny rules in that configuration`.